# Worked Example: Running Claude Fable 5.1 on a Second Cloud

A team runs a coding agent on Claude Fable 5.1 through Claude Platform and plans a second deployment on Microsoft Foundry. Which data policies govern the new deployment?

**Step 1: Check the designation.** Anthropic designated Claude Fable 5.1 a Covered Model, meaning a model subject to additional safeguards, on August 31, 2026.

**Step 2: Check the reach of the policies.** Once a model is designated, the Covered Model policies take effect wherever it is offered: the Claude apps, Claude Platform, Amazon Bedrock, Google Cloud Agent Platform and Microsoft Foundry. Both deployments fall under the same rules.

**Step 3: Apply the retention default.** The agent's prompts and completions are held for at least 30 days on either platform, then automatically deleted unless a safety investigation or a legal requirement on Anthropic applies. The window exists because certain misuse shows up only across many requests, so single-request checks are not sufficient for these models.

**Step 4: Note the effect on zero data retention (ZDR).** Under the standard policy, ZDR is not available on a third-party platform such as an Azure Subscription where Covered Models can be accessed. The same holds for workspaces and Claude Enterprise organizations. ZDR-eligible customers may continue with prior Claude models under existing settings and agreements. Separately, eligible customers will receive a limited-time ZDR option for Fable 5.2, Fable 5.1 and Fable 5, covering their own internal business applications.

**Result.** Adding Microsoft Foundry leaves the Covered Model policies for Claude Fable 5.1 unchanged.